# Architecture record: a scheduled agent on Google Cloud

**Requirement.** A summary agent must run on a schedule, and the team wants the agent, its schedule and a view of rate limits in one configuration for the Anthropic Terraform provider.

**Decision.** Target Claude Models on Google Cloud (Anthropic managed).

**Reasoning.** Google Cloud supports everything that the provider lists for Claude Platform on AWS, including `anthropic_beta_agent`, `anthropic_beta_environment`, `anthropic_skill` and the `anthropic_models` data source. It also supports three items absent from the AWS list: the `anthropic_beta_deployment` resource, used for scheduled deployments, and the `anthropic_rate_limits` and `anthropic_workspace_rate_limits` data sources. The `beta_` types call beta APIs.

**Prerequisites.** The provider block sets `workspace_id` rather than `organization_id`, naming the workspace where the provider acts. Someone has to create that workspace ahead of `terraform plan`. Access is a matter for the cloud's IAM, since `workspace_id` doesn't determine what the credentials can reach.

**Version policy.** An agent's `version` attribute begins at 1, and each apply that modifies the agent publishes a new version and raises the number. Consumers pick up changes in different ways:

- Sessions naming the agent's ID alone use whichever version is latest.
- Sessions naming an ID and a version stay on the named version.
- The deployment references the agent's `version` attribute, so an apply that changes the agent moves the deployment along with it.

The deployment's `agent` argument is written as follows:

```hcl
agent = { agent = {
  id      = anthropic_beta_agent.summary.id
  version = anthropic_beta_agent.summary.version
} }
```

**Consequence.** Moving this configuration to Claude Platform on AWS would mean reworking the deployment and both rate limit lookups.